**Q: A colleague told me you can chunk by meaning instead of by length or headers, and that there's no downside. True?**

The approach exists, but it does have a downside. It is called semantic-based chunking, and it is one of three main strategies for a RAG (Retrieval Augmented Generation) pipeline described in the Claude Academy course "Claude with Amazon Bedrock". Rather than cutting text into equal-length strings (size-based) or splitting at headers and paragraphs (structure-based), semantic-based chunking uses NLP (natural language processing) techniques to group related sentences or sections together. The benefit is more relevant chunks. The drawback your colleague skipped is that it is costly. Weigh that cost against the gain in relevance for your own documents before you choose it.